A charting service owned by another team emits finished images, and your code forwards them to the Claude API unchanged to locate chart elements. Pre-resizing, which means matching Claude's processing size before upload, is unavailable here, so the correction happens once the response arrives. Work out the dimensions Claude shrank the image to, divide the returned pixels by them, and multiply by the original's width and height if you want original pixels. This is coordinate rescaling. It works only when you know the upload's pixel size, which rules out PDFs.